# Questions from the sales team about EFS eligibility

Salespeople at a company that builds on Claude and offers Enterprise Frontier Safeguards (EFS) to its own customers ("end customers") tend to ask the same things. The answers turn on whether the offering being sold is classified as promptable or non-promptable, as most EFS requirements do.

**Can any prospect get EFS on our promptable offering?**
No. With EFS, a promptable offering is limited to eligible end customers.

**At what moment does eligibility count?**
For a promptable offering, the end customer has to be eligible when you first serve them, so check before that first service rather than afterward.

**A prospect isn't eligible. Do we lose the deal?**
Not necessarily. The promptable offering can still serve that end customer without EFS. Standard data retention and human review apply to them.

**Is our non-promptable offering limited the same way?**
On Claude Platform it isn't. You can serve every end customer of a non-promptable offering with EFS. Eligibility is required only of the end customers who store their own safety data and review their own Safety Cases.

**Does that answer carry over to cloud platforms?**
Don't assume so. For a non-promptable offering on a cloud platform, including Claude Platform on AWS, the account team confirms which requirements apply.

**A prospect asked about ZDR instead. Same rules?**
Zero data retention (ZDR) has a different starting point. The requirements for promptable and non-promptable offerings concern EFS; for ZDR, the first step is to check which end customers are eligible.